**Where do I put reference files for a Claude Code project, and how big can they be?**

Two places accept files and folders for threads to read in Claude Code Projects (public beta). When you create the project, use the **Context** field of the **New project** dialog. Afterward, use the project's **Context** tab.

For files you upload at claude.ai/code or in the desktop app, these limits apply:

- Up to 1,000 files at a time
- Up to 2 GB at a time
- Up to 480 MB for a single file

Cloud threads, the cloud sessions that Claude starts for each task, can read the project's folders and files under `/mnt/project-files`.